**We hit the budget mid-run with scripts still open. How do I keep them alive?**

Change the budget first and answer calls second. At the budget of a Claude Managed Agents session with async tools, the server ends a script that makes another call after its first budget error. It also ends scripts it had paused because the agent has a lot of unread output. To keep those scripts, raise or remove the budget before any open call on their thread gets a result. For a call that waits on you, that means adjusting the budget before you send your answer.

One more case applies at the budget: if only MCP Tasks run on a thread, the server cancels them and ends their scripts.